**My understanding is that the Faraday connector for Claude stays inside whichever Faraday account I sign in to. Is that correct?**

That is correct, according to the connector's listing in the Claude marketplace. The listing states that every tool operates only within the Faraday account you authenticate as, and that the tools work over Faraday's own first-party API. The statement covers all of the tools, both those that read configuration and statistics and those that change the account. The account in question is established when you sign in to Faraday and authorize access through OAuth 2.0 on first use.